QR codes, Data Matrix, Code 128, EAN, UPC, PDF417, Aztec and GS1 are among the barcode types that a .NET application can produce as images, from code, with the DevExpress Barcode Generation API. Developers building such an application with Claude will find the matching skill in the DevExpress Office & PDF File API marketplace plugin under the name `devexpress-office-file-api-barcode`.